So that Claude does not have to ask whether a task is finished, the engineer gives it a goal that can be measured. "The endpoint returns 200 with the new field" is one such goal; "the screenshot matches the attached mock" and "All tests in test_status.py pass" are others. A standing instruction in `CLAUDE.md`, the repo file Claude reads when a session starts, completes the setup by requiring that tests be run, and their output shown, before any report of completion. Both practices belong to the feedback loop described in Anthropic's AI-native SDLC playbook (August 21, 2026).